The Billing admin permission is one of the administrative areas that a custom role can grant on a Claude Enterprise plan. Set to either View or Manage, it opens two pages in organization settings. The Billing page holds the plan, seats, addresses, and invoices. The Usage page holds spend limits, credits, and extra usage. As with every admin permission, Billing applies only to members whose role is set to "Custom."